Tickets, CSAT and response times are documented in `support.md`. Campaigns, attribution and leads have their place in `marketing.md`, and CRM, pipeline and opportunities are assigned to `sales.md`. These topic-to-file pairings appear in the list of suggested domain files that follows the Domain Reference File Template, provided by the data-context-extractor skill of Anthropic's Data Analyst plugin in the anthropics/knowledge-work-plugins repository.